A developer at a real estate agency has the client side of virtual home tours configured in the agency's iPhone app. Now agents need to open the tour themselves as the person running the call, and he wonders whether that takes an extra credential.

It does. According to the iOS Meeting SDK reference in the partner-built Zoom plugin, found in Anthropic's anthropics/knowledge-work-plugins repository, `ZOOM_ZAK` is the host authorization token. Its requirement is listed as "Host start", meaning it is needed when a meeting is started as host.

The token does not come from the places used for his other values. The SDK key and secret are under App Credentials in Zoom Marketplace, and the meeting number can be read from an invite. `ZOOM_ZAK` is obtained through the Zoom REST API token flow, so he plans that step for the agents' path.